Hana builds reporting screens for a regional bakery chain in a Blazor app. The owners want monthly sales as lines, store comparisons as bars, and product share as a ring-shaped slice graph. For this she can use devexpress-blazor-charts, a skill in the DevExpress Blazor Components plugin from the Claude marketplace. It generates and configures DevExpress Blazor Charts, namely the components DxChart, DxPieChart and DxPolarChart. The common chart types it covers are line, bar, area, pie, donut, scatter, bubble and financial, so the owners' three requests match line, bar and donut. The skill also covers data binding, which connects a chart to the sales figures, along with axes, series and labels, the parts Hana needs to make each graph readable.